"Analyze my sales data" names a dataset but no question. "Understand why repeat bookings dropped last quarter" names what changed, when it changed, and what the owner wants to learn, and it is the stronger way to state an aim for AI analysis. Claude Academy's AI Fluency for Small Businesses course uses this pair to illustrate its advice on answering "What are you trying to accomplish?": be specific.